**We're planning a chat migration to Zoom Team Chat. What write endpoints does the API give us for it?**

The Chat Migration tag of the Zoom Team Chat API has five POST operations under `/chat/migration/`, according to the Zoom plugin's `team-chat.md` reference in anthropics/knowledge-work-plugins:

| Endpoint (POST) | Migrates | Operation ID |
|---|---|---|
| `/chat/migration/channels/{channelId}/members` | Channel members | `MigrateChannelMembers` |
| `/chat/migration/emoji_reactions` | Chat message reactions | `MigrateChatMessageReactions` |
| `/chat/migration/messages` | Chat messages | `MigrateChatMessages` |
| `/chat/migration/users/{identifier}/channels` | A chat channel | `MigrateAChatChannel` |
| `/chat/migration/users/{identifier}/events` | 1:1 conversation or channel operations | `Migrate1:1ConversationOrChannelOperations` |

The base URL is `https://api.zoom.us/v2`. Scope names are set per operation, so confirm them on each Zoom API Hub operation page first.